**Does judging a tool call use the model?**

It can. When Claude Managed Agents on Amazon Bedrock, currently in beta, evaluates a tool call, it may issue model requests beyond the ones for the agent's own work. Anyone who needs the billing treatment should open AWS's guide to Claude Managed Agents and read its Charges section. The setting that produces these added requests is the permission policy called `auto`, which the agent toolset and MCP toolsets get by default where it is available and no policy is set.